401 and 403 are separate Compliance API failures, and neither is retried until it is fixed. With 401 Unauthorized, the key is not recognized, has been deactivated or has expired; re-enable or replace it, then resend. With 403 Forbidden, create a key that carries the missing scope, or use the right key type, before resending. A 403 returned by a project or file delete can have another cause: the delete was refused by organization settings.